# How to add an MCP server to Claude Code

An MCP (Model Context Protocol) server gives Claude Code extra capabilities, such as new tools. These steps connect a custom document conversion server that is started with `uv run main.py`.

**1. Stop Claude Code.** End any Claude Code session that is running before you add the server.

**2. Run `claude mcp add`.** The command takes two arguments: a name for the server, followed by the command that starts it.

```bash
claude mcp add documents uv run main.py
```

Here the name is `documents`. You choose it, and it can be anything you want. The remainder, `uv run main.py`, is the start command for this particular server. For a different server, substitute the command that starts that server.

**3. Restart Claude Code.** On restart, Claude Code connects to the newly added server automatically.

**4. Test the connection with a real request.** Once the server is connected, Claude can use its tools, and it does so automatically when a request calls for them. The document server in this example provides a tool called `document_path_to_markdown`, so a suitable test is to ask for a conversion:

```text
Convert mcp_docs.docx to markdown.
```

With this server connected, a request to convert that file led Claude Code to run `document_path_to_markdown` on `mcp_docs.docx` and return the contents as markdown. If your server offers a different tool, test it by asking for a task that the tool performs.